**Can't find a `vision=True` flag or an `images=` argument in the Anthropic Python SDK. What switches on image understanding?**

Anthropic's vision example for the Claude Messages API uses neither. It makes the same `messages.create` call as a text-only request, with three top-level parameters: `model`, `max_tokens` and `messages`. The picture is a content block inside the user message.

```python
import anthropic

message = anthropic.Anthropic().messages.create(
    model="claude-opus-5-6",
    max_tokens=1024,
    messages=[
        {
            "role": "user",
            "content": [
                {
                    "type": "image",
                    "source": {
                        "type": "url",
                        "url": "https://platform.claude.com/docs/images/vision-example.jpg",
                    },
                },
                {"type": "text", "text": "What is in the above image?"},
            ],
        }
    ],
)
print(message)
```

Compared with a plain greeting sent to `claude-opus-5-6`, the change is all in `content`, which goes from a string to a list holding an image block and a text block.